**Which transport to pick for a remote MCP server used with Claude**

Claude and a remote server need an agreed way to pass Model Context Protocol (MCP) messages back and forth, and that mechanism is called the transport. Two options work with Claude. The older one, HTTP+SSE, is still supported as a legacy transport but is being deprecated. Its replacement, defined by the MCP specification for remote servers and the one developers should choose, is Streamable HTTP.